**I ran `/mcp` in one of several Claude Code background sessions and got refused. How do I find that session again?**

Look under **Needs input** in agent view. A background session has no interactive terminal of its own, so the `/mcp` settings list and `/install-github-app` can't open their dialogs while nothing is attached. For `/mcp`, the refusal begins:

```text
Can't open MCP settings while no terminal is attached to this background session.
```

After either of those two commands is refused, the session is listed under **Needs input** so that you can find it, attach, and run the command again. Before v2.1.216, a refusal didn't place the session there.